# Worked example: one `headersHelper` script for two MCP servers in Claude Code

A team runs two internal MCP servers that accept short-lived tokens. A static header would go stale, so each server gets a `headersHelper`, a command that Claude Code runs when connecting and whose output it merges into the headers it sends. The same setting suits Kerberos and internal SSO.

```json
{
  "mcpServers": {
    "internal-api": {
      "type": "http",
      "url": "https://mcp.internal.example.com",
      "headersHelper": "/opt/bin/get-mcp-auth-headers.sh"
    },
    "metrics": {
      "type": "http",
      "url": "https://metrics.internal.example.com",
      "headersHelper": "/opt/bin/get-mcp-auth-headers.sh"
    }
  }
}
```

The script tells the servers apart through environment variables. Claude Code sets `CLAUDE_CODE_MCP_SERVER_NAME` to the server's name and `CLAUDE_CODE_MCP_SERVER_URL` to its URL. A third variable, `CLAUDE_PLUGIN_ROOT`, exists only when a plugin provides the server, so it's absent here. In the script, `get-token` stands for the team's own token command.

```bash
#!/bin/sh
token=$(get-token "$CLAUDE_CODE_MCP_SERVER_NAME")
echo "{\"Authorization\": \"Bearer $token\"}"
```

The example follows the helper's rules:

* Stdout carries a JSON object whose keys and values are strings.
* The work has to finish quickly, because Claude Code runs the command in a shell and abandons it after 10 seconds.
* The path is absolute. The working directory varies with where the server was configured, so use an absolute path or put the script on `PATH`.

If either server also had a static `headers` entry with the same name, the helper's value would override it.

As written, the script fetches a new token every time. Claude Code runs the helper at session start and on each reconnect, once the trust rule for project and local-scope servers allows it, and never caches the output. To reuse a token, the team has to build that into the script.